The organizer of a neighborhood food festival needs a sponsor presentation, a simple web page, a printable flyer and a few social posts. She has heard of an Anthropic design tool but assumes that it only mocks up app screens.

Claude Design covers her list. Nate Parrott, the Anthropic product designer who built it, says the team stopped describing it as a tool for product mockups. It became a tool for producing any kind of visual communication: slide decks, landing pages, one-pagers printed as a PDF, emails, animations and visuals to share on social media. Her presentation is a deck, her web page a landing page and her flyer a one-pager. Parrott thinks of Claude Design as "one click above product design," by which he means that a person collaborates with Claude on visuals whose main job is communication and ideation.